**Where Link is available**

Link, the digital wallet from Stripe, is offered in exactly one Anthropic product: Claude Duet. Claude Duet is a research preview for people on Pro and Max plans in the US. A US payment method is also required. Link isn't available in Claude, in Cowork, or in Claude Code for now, so approved purchases through Link have to be made from Claude Duet.